A maintenance manager must decide where to send his crew this week. One press was down for a single long stretch, while a packing line kept stopping for a minute or two all day. A list sorted only by lost time could bury the packing line's pattern.

The daily-production-report skill in the Claude for Manufacturing plugin ranks the downtime log two ways and always shows both: by total minutes and by frequency. The skill's reasoning is that these describe different problems. One long outage and forty chronic small stoppages can total the same minutes, and the second is usually the more fixable of the two. A single ranking hides whichever problem it does not sort by. With both in the morning report, the manager sees the long outage in the minutes ranking and the repeated stops in the frequency ranking.